**Our app is built with Capacitor and our game is in Unity. I assume the OneSignal plugin for Claude Code only handles native iOS and Android?**

No, its coverage is wider than that, and both of your projects are included. The OneSignal plugin for Claude Code supports ten kinds of project: web, iOS, Android, React Native, Expo, Flutter, Cordova, Ionic, Capacitor and Unity. You point Claude at the project, and the plugin detects the platform before it installs and initializes the OneSignal SDK. That means the Capacitor app and the Unity game can each be onboarded onto OneSignal with the same plugin, as can a website or a native iOS or Android app.